A designer on a Mac notices that her Claude conversations from Excel do not show up in Word, and asks the office Mac admin where they are stored.

On macOS, the Claude Office add-in keeps its data in a per-app sandbox container, so each Office app has its own history. For Excel, the location is:

```
~/Library/Containers/com.microsoft.Excel/Data/Library/WebKit/WebsiteData/Default
```

Each subfolder there is one origin, the scheme, host and port that a web page is served from. The subfolders are named with a salted hash, so the names alone do not reveal the site. To identify one, the admin reads the plaintext `origin` file inside it. The claude-for-msft-365-install plugin's export guide lists this path, and its macOS export groups data by app for the same reason.